Priya maintains a small open-source mapping library, and she ends most coding sessions the same way: she saves her changes, sends them to GitHub and asks for review. She wonders whether Anthropic has written that routine down for Claude Code, its agentic coding tool for the terminal, in a form she can read.

It has. The GitHub repository anthropics/claude-code holds a Claude Code command file at `.claude/commands/commit-push-pr.md`. The file opens with frontmatter, a block of settings between two `---` lines, and one of those settings states the command's purpose:

```
description: Commit, push, and open a PR
```

PR stands for pull request. The description matches the three actions in the file name, so Priya can open that path in the repository and read the instructions that follow the frontmatter.